**Q: I'm curious where these long AI-assembled research reports tend to go wrong. What does Anthropic's initiating-coverage skill flag as the biggest failure when putting the final report together?**

It names taking shortcuts because of length as the most common mistake. The skill's Task 5 (Report Assembly) reference, in the equity-research plugin of the anthropics/financial-services GitHub repository, says many reports fail because they use placeholders like "details would be included here" or "see model for data" instead of actually writing or extracting the content. Its instruction to Claude is to write every section in full, extract every table, embed every chart and use whatever tokens are needed.